**Our alerting treats every 429 as "we blew the rate limit." Is that accurate for Compliance API local session transcripts?**

Not always. On very large sessions, the local session messages endpoint can send a 429 whose `error.details.error_code` is `transcript_read_server_busy`, and that code does not mean your organization exceeded a rate limit. Inspect the code before alerting. To recover, wait the number of seconds in the `retry-after` header and resend the identical request, keeping the same `page` value if it had one. In Python, with `resp` as the HTTP response and `send` reissuing the unchanged request:

```python
import time

if resp.status_code == 429:
    details = resp.json()["error"].get("details") or {}
    if details.get("error_code") == "transcript_read_server_busy":
        time.sleep(int(resp.headers["retry-after"]))
        resp = send()
```